**Test plan for a service that verifies agent tokens**

Scope: an internal service that accepts agent tokens from self-hosted Claude Managed Agents, ahead of an upgrade from 0.17.0 or earlier. The main hazard is a deny rule that stops matching and reports no error, so most cases assert a denial.

| Case | Token under test | Expected result |
| --- | --- | --- |
| 1 | Blocked agent, old `sub` format | Denied |
| 2 | Blocked agent, `sub` ending in `/issuers/<tenant>/agent/<agent-id>` | Denied |
| 3 | Allowed agent, no `nbf` claim | Accepted |
| 4 | Allowed agent, `nbf` 15 seconds before `iat` | Accepted, lifetime counted from `iat` |
| 5 | Blocked issuer, HTTPS URL in `actor_iss` | Denied |

Cases 1 and 2 pass most simply when the rule matches on `agent_id`, plus `iss` if the service trusts several issuers. A rule that must use `sub` has to match both its current value and the new format, where `<tenant>` is normally `default`.

Case 3 protects rollback. The old release doesn't send `nbf`, so the service shouldn't require it while going back is possible. Case 4 covers the claim as the new release adds it.

Case 5 applies when an issuer's `issuer_url` moves from `http://` to HTTPS. Every rule that matches the issuer's URL needs the HTTPS URL added. `actor_iss` is one of four places to check, so write matching tests for the other three: your own authorization service's rules and grants, rules on headers filled with `from: creator_issuer`, and rules on `principal.issuer` in callback requests for short-lived tokens.